The Glean plugin for Claude includes two hooks, which are steps that run when a particular event occurs. One is PreToolUse, and it runs before a tool call. The other is SessionStart, and it runs when a session starts. The hooks are listed alongside the plugin's six skills and six agents.